**Delete User Profile: 200 response (Claude API)**

The Claude API's Delete User Profile endpoint, `DELETE /v1/user_profiles/{user_profile_id}`, answers a successful request with status 200 and a JSON body like this one:

```json
{
  "id": "uprof_011CZkZCu8hGbp5mYRQgUmz9",
  "type": "user_profile_deleted",
  "user_profile_id": "uprof_011CZkZCu8hGbp5mYRQgUmz9"
}
```

The body is a `DeletedUserProfile` object. Here `user_profile_id` names the profile that was removed, the deprecated `id` field repeats that value, and `type` carries its constant `user_profile_deleted`.